The pipeline pattern, as presented in the Claude Cookbook notebook "Claude Skills for financial applications" (October 15, 2025), means chaining several Claude Skills into one automated workflow instead of creating documents individually. The notebook describes the pattern as essential for production systems that must generate multiple related documents from the same data source. Its example chains Anthropic's Excel, PowerPoint and PDF Skills into a reporting solution that would traditionally call for several tools and manual coordination.